Under the thinking display values `"omitted"` and `"updates"` (the latter in beta), a thinking block that holds reasoning still produces delta events in a Claude Messages API stream. It sends at least one `thinking_delta` whose `thinking` string is empty, followed by the block's signature. Empty deltas are not limited to such blocks: a thinking block that does have text can also begin with them.